**Claude in our Slack channel says a host isn't allowed. It was a plain HTTP request to a public site. Isn't that open by default?**

It's the opposite: outbound network access in a Claude Tag channel session is deny-by-default. For requests that go through Agent Proxy, which allows or blocks these outbound calls, a host is reachable only when one of these permits it:

* a connector or an allowed domain that applies to the channel
* the network access setting of the environment that the scope's sessions run on

Agent Proxy blocks everything else. So Claude may report that a host isn't allowed, a network request was blocked, or a page can't be fetched, even for ordinary HTTP. For sandbox commands, a blocked domain can also refuse an otherwise allowed host.